A product built on Claude can enforce a limit in its web app and leave its own API without one. The API then gives end customers a path to Claude that bypasses the restriction, so the offering might be promptable despite the web app's controls. Searching for any such alternative path is the workaround check, one of the guardrails that keep a non-promptable offering's limits working.